**My notes say Amazon Bedrock and Azure-hosted Foundry both support four models for keeping thinking after compaction. Same four, so one config covers both?**

The counts match, but the lists overlap on only three. For compaction and preserved thinking, the Messages API beta that keeps thinking blocks valid in turns after an API-written summary, Amazon Bedrock and Microsoft Foundry (hosted on Azure) both support Claude Opus 5.5, Claude Sonnet 5.5 and Claude Haiku 5.5. The remaining slot differs:

| Platform | Fourth model |
| --- | --- |
| Amazon Bedrock | Claude Fable 5.1 |
| Microsoft Foundry (hosted on Azure) | Claude Sonnet 5.6 |

A shared model choice has to come from the three common ones. Claude Fable 5.1 isn't listed for Azure-hosted Foundry, and Claude Sonnet 5.6 isn't listed for Amazon Bedrock. The feature needs the `compact-2026-09-04` beta header.